The integration test in the zoom-cobrowse-sdk skill, from the partner-built Zoom plugin in anthropics/knowledge-work-plugins, checks a Zoom Cobrowse SDK setup with two separate browsers, or with one incognito window and one normal window. In the customer browser, the tester opens the customer page, clicks "Start Cobrowse Session" and notes the 6-digit PIN displayed. In the agent browser, the tester opens the agent page and enters that PIN. The session then connects and the agent can see the customer's page, at which point annotations, data masking and remote assist can be tested.